Four buttons are sketched on the admin screen of a laundromat-management tool: Hold, Resume, Retire and Run now. They should control the agent that compiles machine-usage reports every Monday.

That recurring job is a scheduled deployment in Claude Managed Agents (beta), and each button matches one action method. In the Python SDK, which sets the `managed-agents-2026-04-01` beta header automatically:

```python
client.beta.deployments.pause(deployment.id)    # Hold
client.beta.deployments.unpause(deployment.id)  # Resume
client.beta.deployments.archive(deployment.id)  # Retire
client.beta.deployments.run(deployment.id)      # Run now
```

Over raw HTTP these are `POST /v1/deployments/{deployment_id}/pause`, `/unpause`, `/archive` and `/run`, with the beta header sent by hand.

Hold suppresses upcoming scheduled triggers while running sessions continue. Resume restarts at the next occurrence without backfilling missed ones. Run now creates a session immediately, even while paused. Retire deserves a confirmation dialog, since archiving is terminal: the schedule stops and the deployment can no longer be modified.